**Q: Our monitoring alerts on failed Claude API requests. Since we use the strict prefix mode, will an unplanned change of model in the middle of a chat show up there?**

It won't. The `"error"` mode of `prefix_mismatch_behavior` exists to make edits loud, meaning changes to the conversation content that comes before a replayed `thinking` block. Swapping the model is not an edit, and as of 2026-09-03 it does not fail the request, so an alert on failures stays quiet. A separate model check handles the switch, and it drops any `thinking` block that the new model cannot read instead of rejecting the call. To spot lost reasoning on a downgrade such as Claude Fable 5.1 to Claude Opus 5, turn the beta header on and look for `thinking_dropped` entries with the reason `model_binding_mismatch`.